On Monday, Rashid copied the address of the page framing his recipe planner in Claude into the planner's list of permitted parent pages, and it worked. In Tuesday's new conversation the address was different and the planner was blocked again.

That address is the sandbox host: the subdomain of `claudemcpcontent.com` that serves an MCP App's view, a rendered instance of the app's UI in Claude. When the server doesn't set `ui.domain`, the sandbox host differs between conversations, so a copied value stops matching.

Rashid's MCP server should set `ui.domain` on the view's `ui://` resource. The `domain` field goes under `_meta.ui`, together with `csp` and `permissions`, on the content item that the `resources/read` handler returns. The host derives from the server URL. He then lists that exact host, plus `https://claude.ai`, in his site's `frame-ancestors` directive.